Repository clones, uploaded files, a local transcript, and a copy of Claude's memory can remain on a self-hosted runner after the Claude Tag session that left them is deleted on Anthropic's side. Removing them is the job of whoever runs the environment, and running each session in its own fresh container keeps later sessions from reading them. Neither the actions that delete Claude-side data nor the Enterprise plan's **Retention period for Claude Tag sessions** setting touches files on the runner.